The mock-up for a landscaping company's conversation viewer has six colored labels, one of them "deleted", and an "open transcript" button on every row. Some brand-new cloud conversations produce an error when the button is pressed.

In the Compliance API remote session list (`GET /v1/compliance/apps/sessions/remote`), `status` is one of five values: `pending`, `active`, `paused`, `archived` or `failed`. Deleted sessions are never returned, so the sixth label has nothing to mark.

The error comes from `pending` rows. A session is `pending` while it is being provisioned and has no transcript yet, so `GET /v1/compliance/apps/sessions/remote/{session_id}/messages` returns 404 for it until provisioning completes. The viewer disables the button for those rows and checks again later. It also passes unrecognized statuses through, since new ones ship. Both endpoints require Claude Enterprise and a Compliance Access Key with the `read:compliance_user_data` scope.